**`type: "custom"` tools in the MongoDB Atlas example for Claude Managed Agents**

A `type: "custom"` tool is one whose handler runs in the host application. In the Claude Cookbook's MongoDB Atlas example, every tool given to the Claude Managed Agent has this type. When the agent calls one, the session pauses, the Python notebook executes the handler using `pymongo` (the MongoDB client), and the JSON result is sent back to the session. The agent never touches the database or the connection string.